Content to be uploaded to the Claude API from TypeScript may live at a URL, on disk, or in memory, and the Anthropic TypeScript SDK has an input form for each case. Remote content can be passed as the `Response` from the built-in `fetch`. A local file can arrive as an `fs.ReadStream`. Code with access to the web `File` API can build a `File` instance, and raw bytes can be wrapped by `toFile`. Any of these four values is valid for an upload parameter such as `file` in `client.files.upload()`.

```typescript
await client.files.upload({
  file: new File(["my bytes"], "file.txt", { type: "text/plain" })
});
```